Hosted on Anthropic is the only hosting option on Microsoft Foundry for eleven Claude models, listed here with their default deployment names:

- Claude Fable 5.2, 5.1 and 5: `claude-fable-5-2`, `claude-fable-5-1`, `claude-fable-5`
- Claude Mythos 5.2, 5.1 and 5, all with limited availability: `claude-mythos-5-2`, `claude-mythos-5-1`, `claude-mythos-5`
- Claude Opus 5.6, 4.7, 4.6 and the deprecated 4.5: `claude-opus-5-6`, `claude-opus-4-7`, `claude-opus-4-6`, `claude-opus-4-5`
- Claude Sonnet 4.6: `claude-sonnet-4-6`

These models cannot be deployed as hosted on Azure.